**Q: Sanity-check my scoring scheme for a Claude API bug-fixing agent? It gets +1 for a working fix and −0.5 for each command that errors along the way.**

Work out what an agent that does nothing would earn. It scores 0. An agent that hits three errors and then fixes the bug scores 1 − 1.5 = −0.5, which ranks real success below idleness.

That is a degenerate policy, a strategy that scores well on the metric without solving the task, and your scheme can make it the best option. Whenever the penalties for trying and stumbling outweigh the reward for succeeding, "do nothing" wins. Rebalance the penalties and any partial credit so that a messy success still beats not attempting the fix.